**Which license applies to a path in `managed-agents/assistant-ui`**

Working out the license of a file in the assistant-ui × Claude Managed Agents quickstart depends on which of two groups it belongs to. Third-party assistant-ui components, among them `lib/utils.ts`, fall under the MIT license. The repository-root license of anthropics/claude-quickstarts governs the other group, the code that is the quickstart's own. According to the quickstart's `components/NOTICE.md`, that group consists of `app/`, `lib/`, `setup/` and `components/tool-uis/`, so `lib/` is named as quickstart code while its `utils.ts` file is named as an assistant-ui component.